`/screen` is a slash command in the equity-research vertical plugin of Anthropic's GitHub repository anthropics/financial-services. It is defined in the file `plugins/vertical-plugins/equity-research/commands/screen.md`, and its job is to run a stock screen or generate investment ideas. The file's description field reads:

```
description: Run a stock screen or generate investment ideas
```

Vertical plugins in this repository bundle skills, slash commands and data connectors by financial-services vertical. The repository's README warns that nothing in it constitutes investment, legal, tax or accounting advice.